Reaching `git.max_session_transfer_bytes` ends a session's Git traffic for the time being on a self-hosted Claude Managed Agents server: the session's next Git requests are refused with a `403`. The setting counts the bytes that one server carries for the session, uploads and downloads combined, and its default is 8 GiB. The total is not kept for the session's whole life, because it returns to zero whenever a sandbox picks up the session.